For a bug report, a QA tester named Oksana asked Claude Code to take a screenshot of a broken checkout page through Claude in Chrome and keep it as a file. No image ever appeared in any folder, so she went back to capturing the page by hand.

Her version of Claude Code was the cause. Screenshot actions in Claude in Chrome have a `save_to_disk` option, and before version 2.1.211 it did nothing. Claude Code 2.1.211 (July 15, 2026) made `save_to_disk` write the image to disk and return the path, so the file exists and its location comes back with the result. That release also hardened Claude in Chrome's validation of file-upload paths.

Oksana checks `claude --version`, updates to 2.1.211 or later, repeats the request, and attaches the file at the returned path to her ticket.